**Q: I've got an `AnthropicVertex` client set up in Python. What's the minimum I have to pass to actually get an answer out of Claude?**

Call `client.messages.create`, the core function for making requests to Claude with the Anthropic Python SDK on Google Cloud's Vertex AI. It requires three parameters:

- `model` is the name of the Claude model you want to use.
- `max_tokens` is a safety limit on the length of the response.
- `messages` is the conversation history you are sending to Claude.

All three appear in this request:

```python
message = client.messages.create(
    model="claude-haiku-4-5@20251001",
    max_tokens=1000,
    messages=[
        {
            "role": "user",
            "content": "What is quantum computing? Answer in one sentence"
        }
    ]
)
```